Claude Cowork projects are kept separate by audience in Alice Fong's workflow on Anthropic's corporate finance and strategy team. She has one project for the monthly financial review and another for the board deck. Her reason is that the two differ in tone and conventions, so each project's memory differs too, and she says Claude generates content accordingly.